After a coworker configured her laptop, Priya was unsure whether Claude Code was really giving her the plain output meant for her screen reader, and she could not tell which method the coworker had used. She started by typing a test prompt and listening for clutter.

There is a quicker check. Whenever Claude Code's screen reader mode (plain, sequential, labeled text, available from version 2.1.181) is active, the session's first line says so. From Claude Code v2.1.206 onward, that line also names the method:

```
[Screen Reader Mode: on via flag]
```

The ending changes to `via env` or `via settings`. These match the three ways to enable the mode: `claude --ax-screen-reader`, the `CLAUDE_AX_SCREEN_READER=1` environment variable, and `"axScreenReader": true` in `~/.claude/settings.json`.